**`/phone/inbound_blocked/extension_rules/statistics` (Zoom Phone API)**

`/phone/inbound_blocked/extension_rules/statistics` is the Zoom Phone API path for an account's inbound blocked statistics: GET lists them and DELETE deletes them. The Phone reference in the partner-built Zoom plugin for Claude also lists a PATCH on the sub-path `blocked_for_all`, which marks a phone number as blocked for all extensions.

```
GET    /phone/inbound_blocked/extension_rules/statistics                  ListAccountLevelInboundBlockedStatistics
DELETE /phone/inbound_blocked/extension_rules/statistics                  DeleteAccountLevelInboundBlockedStatistics
PATCH  /phone/inbound_blocked/extension_rules/statistics/blocked_for_all  MarkPhoneNumberAsBlockedForAllExtensions
```